**Q: I'm new to this. My script shows the start of a conversation first, but I'd like the latest messages on top. Can the Compliance API do that for me?**

Yes. The Claude Compliance API's Get chat messages endpoint has an optional `order` query parameter that sets the sort direction of messages within the response. It accepts two values. `asc` returns the oldest messages first, and `desc` returns the newest first. You are seeing the beginning of the conversation at the top because `asc` is the default.

For newest-first output, request:

```
GET /v1/compliance/apps/chats/claude_chat_abc123/messages?order=desc
```

Here `claude_chat_abc123` stands in for the ID of your chat.